A retirement planner mostly recommends pooled funds, not single shares. She wants to know whether a market data connection for Claude covers funds, and whether it has anything relating to her sign-in and how much of the service she has used.

The Twelve Data connector for Claude lists tools, meaning named functions it makes available, for both concerns. Three are fund and reference tools, and two more are named for authentication status and API usage:

```
get_etf_data
get_mutual_fund_data
get_reference_data
auth_status
get_api_usage
```

ETFs (exchange-traded funds) and mutual funds each have a tool of their own. Usage is relevant because rate limits depend on the plan: a free API key is available at twelvedata.com, and paid plans unlock higher rate limits. The planner makes her requests in plain English, with no API knowledge needed.